A craft brewery generates tasting notes through Claude Platform on AWS, and its developer is hand-assembling a call that lists only the times Anthropic staff viewed its data.

The call reads the Compliance API Activity Feed. It is a `GET` over HTTPS, signed with AWS credentials, with these parts before signing:

```http
GET /v1/compliance/activities?activity_types%5B%5D=anthropic_access
Host: aws-external-anthropic.{region}.api.aws
anthropic-version: 2023-06-01
```

He replaces `{region}` with the region of one of the brewery's workspaces. The query string is optional, and it limits the response to Access Transparency events, the records named `anthropic_access`.

The `%5B%5D` stands for a pair of square brackets and must remain encoded. If it is sent as literal brackets, the signature won't match. The signing IAM principal needs the `aws-external-anthropic:ListComplianceActivities` action.